**Claude Mythos 5 through bedrock-runtime: surely fallback is supported?**

*Mythos 5 is supported for client-side fallback on Amazon Bedrock, so I figured that bedrock-runtime has it as well. Can someone confirm?*

That assumption doesn't hold. Amazon Bedrock (bedrock-runtime) has its own list for client-side fallback, the SDK middleware that retries a refused request on the next model you name, and Claude Mythos 5 isn't on it. The newer Mythos versions are. On bedrock-runtime, the feature is in beta on the Messages API for these eleven models:

- Claude Fable 5.2, Fable 5.1, Fable 5
- Claude Mythos 5.2, Mythos 5.1
- Claude Opus 5.6, Opus 5.5, Opus 5
- Claude Sonnet 5.6, Sonnet 5.5
- Claude Haiku 5.5